The road trip planner README in anthropics/claude-quickstarts describes what its planner agent, configured on `claude-sonnet-5`, does when the National Park Service (NPS) rejects its key. The rejection follows from switching off header injection on the vault credential, so that the request carries an unsubstituted placeholder. The agent shows the status and body of the response and retries the documented header location once. It then says plainly that NPS is rejecting its key, and it keeps planning with the weather API.